**Q: My agent's job has grown too big for it to do well alone. Does Claude Managed Agents have a way to split the work up?**

A: That situation is what multiagent orchestration is for. When there is too much work for a single agent to do well, a lead agent breaks the job into pieces and delegates each piece to a specialist. Every specialist has its own model, prompt, and tools. Anthropic's example is an investigation: the lead agent runs it while subagents fan out through deploy history, error logs, metrics, and support tickets. Multiagent orchestration was in public beta as part of Managed Agents as of May 19, 2026.